About 30% more tokens for identical text is what Anthropic tells developers to expect when they migrate from Claude Sonnet 4.6. By that approximate figure, a passage that counted as 1,000 tokens would count as roughly 1,300. The cause is a new tokenizer, which is the part that divides text into tokens, and it comes with Claude Sonnet 5 (`claude-sonnet-5`).